**Sorting roadmap work by confidence**

Work 3-6+ months out is directional: strategic bets with flexible scope and timing, filed under Later. Work in the next 1-3 months is scoped and prioritized but unstarted, with good confidence about what and less about exactly when, and goes under Next. Committed work in the current sprint or month, where confidence in scope and timeline is high, belongs under Now. That is how the roadmap-update skill in Anthropic's Product Management plugin defines the Now/Next/Later format.